Claude Platform on AWS is postpaid: payment is in arrears only, and prepaid credits are not offered. Anthropic meters usage in Claude Consumption Units (CCUs), the platform's billing unit, and sends the quantity to AWS Marketplace once an hour. Invoices follow a slower schedule and arrive monthly. The metered quantity excludes tax, because metering is pre-tax and AWS Marketplace takes care of tax.